Rafael asked Claude Code to have several helpers review his open-source charting library and push back on each other's conclusions. Rows appeared in the list below his prompt, so he assumed the group was running, but each helper simply reported back without any debate.

He had enabled agent teams, the experimental Claude Code feature (`CLAUDE_CODE_EXPERIMENTAL_AGENT_TEAMS=1`) where independent teammates message each other under a lead session. Even so, Claude may sometimes use subagents, which return results to the main agent, instead of creating a team.

The list below the prompt input is the agent panel, and subagents appear in it just as teammates do. Seeing rows there does not confirm that a team formed. When Claude has spawned subagents instead, the fix is to ask again and explicitly request an agent team. Rafael rewords his prompt to say that he wants an agent team for the review.